The output `header: True, body: False` is what this Python script prints after saving a Notion key to a Claude Managed Agents (beta) vault created earlier as `vault`. Both values appear because responses always carry the two resolved booleans of `injection_location`, the field that picks which request parts receive the secret.

```python
env_credential = client.beta.vaults.credentials.create(
    vault_id=vault.id,
    display_name="Notion API key for sandbox",
    auth={
        "type": "environment_variable",
        "secret_name": "NOTION_API_KEY",
        "secret_value": "ntn_your-secret-here",
        "networking": {
            "type": "limited",
            "allowed_hosts": ["api.notion.com"],
        },
        "injection_location": {"header": True},
    },
)
if env_credential.auth.type == "environment_variable":
    location = env_credential.auth.injection_location
    print(f"header: {location.header}, body: {location.body}")
```

The method doing the work is `client.beta.vaults.credentials.create`.